Two self-hosted environments, say staging and production, cannot share one queue credential in Claude Managed Agents, because its scope is a single environment's work queue. Each one needs its own, created by choosing "Generate environment key" in the Console. Since a leak has no quick revocation path at Anthropic, you keep the value in a secrets manager and rotate it upon exposure. This credential is the environment key, `ANTHROPIC_ENVIRONMENT_KEY`; on Claude Platform on AWS and Claude Models on Google Cloud (Anthropic managed), Console-generated ones are not usable.